**Is HKCU good enough for locking down Claude Code on Windows?**

*A colleague set our Claude Code restrictions in the current-user registry and says that it's enforced, because registry policy is registry policy.*

Your colleague is overestimating that key. Claude Code does read `HKCU\SOFTWARE\Policies\ClaudeCode` as a managed settings source on Windows, but it has the lowest priority of the four sources, and it can be written without elevation. A user can change it, so treat it as a convenience default and not as an enforcement channel. For registry policy that resists tampering, use `HKLM\SOFTWARE\Policies\ClaudeCode`, which requires admin privileges to write.